The change-request skill in Anthropic's Operations plugin ends with three tips. The first is to be specific about impact: "Everyone" is not an impact assessment, but "200 users in the billing team" is. The second is to always have a rollback plan and to plan for failure even when confident. The third is to communicate early, on the reasoning that "Surprises create resistance. Previews create buy-in."